Fanning work out to parallel subagents multiplies token usage, since one request can spawn many subagent conversations. Anthropic's orchestration mode example, written with the Claude API's Python SDK for `claude-opus-5-6`, gates fan-out behind two conditions. Either the user explicitly asks for a workflow, or a system message confirms that orchestration mode, the session-level switch for default fan-out, is on.

```python
"Opt-in: only use this tool when the user explicitly asks for a workflow, or when a "
"system message confirms that orchestration mode is on.\n\n"
```

This text is the opt-in rule, placed in the description of the custom `Workflow` tool that launches the subagents.